To make search results more relevant and to produce concise answers, Coinbase applies Claude to knowledge bases and customer data that the company already has. The system doing this is Coinbase's help center search. Anthropic's case study lists it beside the customer support chatbot and the agent assist tool as the exchange's three key Claude integrations.